Table aliases that are just `a`, `b` and `c` are discouraged in favor of short names that carry meaning when Claude writes SQL with Anthropic's Data Analyst plugin. For readability, Claude is also told to give every major clause a line of its own, keep indentation and formatting consistent, and add comments explaining the "why" wherever the logic is not obvious. The four rules are part of the plugin's `/write-query` skill.